Section 5.3 Lifestyle Considerations of the NIH-FDA Phase 2/3 clinical trial protocol template is where a protocol describes lifestyle or diet restrictions that apply during any part of the study. The template's examples are food and drink restrictions, timing of meals relative to dosing, intake of caffeine, alcohol or tobacco, and limits on activity. Considerations for household contacts belong there too. If a trial has no such content, Section 5.3 is noted as not applicable. The template comes with the clinical-trial-protocol skill in Anthropic's anthropics/healthcare repository.